Code that parses a Claude Tag Bundle's plugin list for Slack handles one response shape, whether it just read the list or just updated it. It should also allow for entries that don't load, such as deleted plugins. In the Claude Tag API (beta, Claude Enterprise only), the entries sit in `plugin_ids`, next to `bundle_id`, in an object whose `type` is `bundle_plugins`:

```json
{
  "type": "bundle_plugins",
  "bundle_id": "capp_011CZkZjLP1cWxj5EtMmdgbq",
  "plugin_ids": ["plugin_01Hq3vX8kZcN2mB7pR4tY9wL", "plugin_01Mr2wP7sU3aJ8vX5cY6nS9t"]
}
```